NEXT-DIRECTIONS is where Anthropic's launch-your-agent Claude Code skill has Claude write the swap-to-real route for any mocked connector. The entry states which MCP server, which vault credential type and which gate the real connector will use. Claude is also told to tell the founder which mock it used and why. Both duties apply whichever style was chosen, the outbox mock or the custom-tool mock.